A single trailing letter can break a webhook handler for Claude Managed Agents (beta). If the handler compares against the stream name `session.status_idle`, it misses the webhook type, which is `session.status_idled`. Check each webhook name instead of copying it from stream code. A second assumption also needs care: persisted events are named `{domain}.{action}`, but the stream-only event deltas do not follow that convention.